Mei works as a research software engineer in a university lab. The server she wrote to let Claude run the lab's analysis jobs lives on her laptop, and now colleagues are asking to use it. She needs an address they can reach, a way for them to log in, a handoff of results between steps, and a fix for slow jobs that get cut off.

All four needs appear in "Serve it to other people", a part of the Claude Academy course "Build an MCP server", which teaches building servers for the open standard MCP. Its lessons run in this order:

1. Give your MCP server a URL
2. Choose a sign-in option for your MCP server
3. Pass data from one MCP tool to another
4. Keep long-running MCP tools from timing out

The timeout lesson is the last one before the course quiz.